**Does Claude Opus 4.8 reason on every single turn? Half of my chat traffic is trivial follow-ups and I don't want to burn tokens on them.**

Not with adaptive thinking enabled. In that thinking mode, Claude Opus 4.8 at its May 28, 2026 launch triggered reasoning only when a turn needed it. Measured against Claude Opus 4.7 at the same effort level, it wasted fewer thinking tokens.

Know your starting effort level when you compare the two models. On Claude Opus 4.8 the effort parameter defaulted to `high` across all surfaces, including Claude Code and the Messages API. A request that omitted the parameter ran at `high`, so match the level on both models before you compare thinking token usage.